**Is the routing prefix optional? I'd like to send the plain base ID for Claude Opus 5 to Bedrock and keep things short.**

In most AWS regions it's required. An Amazon Bedrock request that passes a Claude base model ID with no prefix fails there with an HTTP 400 error such as:

```text
Invocation of model ID anthropic.claude-opus-5 with on-demand throughput isn't supported. Retry your request with the ID or ARN of an inference profile that contains this model.
```

An inference profile ID is the base ID with a prefix and a period in front, so `global.anthropic.claude-opus-5` is one valid choice for Claude Opus 5. The profile's ARN works too. Exceptions exist: AWS's model card for a model can show regions where the base model ID works on its own, so check the card before depending on the short form.